`CMA_SERVER__API_KEY`, found in the `.env` file of the self-hosted Claude Managed Agents quickstart stack, holds that server's API key. Clients authenticate to a self-hosted server with this server API key in place of a Claude API key. The SDK and the `ant` CLI read the key from `ANTHROPIC_API_KEY`, so copy it there from the directory that contains `.env`:

```bash
export ANTHROPIC_API_KEY=$(grep '^CMA_SERVER__API_KEY=' .env | cut -d= -f2)
```